**Stratified random split by `tags[0]`**

A stratified random split is how eval cases are assigned to train and test before hill-climbing a Claude-powered app, the process of improving it over repeated rounds against a fixed eval. Cases are drawn at random, with each case's first tag, `tags[0]`, defining the strata. Train is the slice whose transcripts are read to propose changes, and test is the held-out slice that supplies the headline score. The baseline score, which is the unmodified app's result, is never used as the criterion for assigning cases.